Picture a developer who starts a Claude Managed Agents (beta) session with two vaults, the stores that hold registered credentials, and both vaults have an MCP credential for the same server URL. The session uses the credential from the first vault in which a match exists. To make a particular vault's token the one the agent authenticates with, put that vault's ID ahead of the other in the `vault_ids` parameter passed at session creation.